Every Monday, a systems administrator compared an HR transfer list against Claude Enterprise groups and moved people by hand, and he still missed a few. Directory sync (SCIM) removes that chore. It pushes members and their group memberships from the company directory into the Claude Enterprise organization through the identity provider, automating both group structure and provisioning. When someone changes teams in the directory, Claude follows. This matters beyond convenience, because a control is only as accurate as the membership list underneath it. The no-upkeep benefit has a condition: if the directory is already accurate, sync keeps Claude groups matched to it without manual work. He checked the directory's team data first, confirmed single sign-on was configured, and then turned on SCIM.